To put a verified AWS KMS key to work on a specific Claude Platform workspace, go to the Data retention page in the Claude Console and choose that workspace in the top dropdown menu. The irreversible change is completed by clicking **Save**, ticking the checkbox that says you read the documentation for customer-managed encryption keys (CMEK), and clicking **Confirm**, after which **Workspace settings updated.** is shown. Before saving, the key itself is chosen under the setting labeled **Encryption key**.